**Empty write access lists aren't proof that access stayed the same**

A Claude Tag Bundle event can hold an item for a GitHub organization that shows no repository gaining or losing write access, even though access did change. This happens when the edit added or removed an `owner/*` entry. The Activity Feed writes `owner/*` as the value `all`, so look for it in `access_mode` and `previous_access_mode` within that `github_access_changes` item of `ccr_agent_proxy_profile_updated`. Access to the beta Claude Tag API is limited to Claude Enterprise organizations.